**`context_token_threshold`**

`context_token_threshold` is an optional field of `compaction_control` on the Anthropic Python SDK tool runner (`client.beta.messages.tool_runner`, SDK 0.74.1 or later). It sets the token count that triggers compaction, the step in which the conversation history is cleared and replaced by a summary. The default is 100,000, per the Claude Cookbook tutorial of November 24, 2025. A lower trigger is set like this:

```python
compaction_control={"enabled": True, "context_token_threshold": 5000}
```

The field belongs to SDK-based compaction. For Opus 4.6, the same tutorial recommends server-side compaction.